The endpoint URL of a listing in the Claude Connectors Directory is the address that Claude uses to reach the provider's MCP server. Providers occasionally update this URL. A provider might, for instance, move its server from `https://mcp.example.com/sse` to `https://mcp.example.com/mcp`. Such an update is routine and happens on the provider's side. The Connectors Directory is the catalog of MCP servers shared by claude.ai, Claude Desktop, Claude Mobile, Claude Code, and Cowork.